**What type `available` in `stop_details` means**

An application inspects a Claude API response and finds `stop_details.resumption` with the type `available` and a token next to it. The `stop_reason` reads `max_tokens`, the finished blocks sit in `content`, and a partial piece of writing appears separately as an `incomplete_text` item in `incomplete_content`. This combination describes a turn that paused at its output limit and can be continued, which is how the Resumable Messages beta reports such a pause.